**Q: I think I can block a directory connector before anyone has even requested it. Correct? And can I undo that later?**

Correct on both counts. The Claude API's beta Organization endpoints manage this with a Connector Request Block, and the same path handles setting and removing it:

```
POST   /v1/organizations/connector_request_blocks/{directory_connector_id}
DELETE /v1/organizations/connector_request_blocks/{directory_connector_id}
```

The `POST`, Set Connector Request Block, blocks one directory connector for the organization regardless of whether any member asked for it. The `DELETE`, Delete Connector Request Block, removes the organization's block for that directory connector, after which members can ask for the connector again.